One file in a folder of customer agreements is a scan too poor to read, and the attorney who pointed the review at that folder fears it will quietly drop out of the results. The `/tabular-review` skill of the corporate-legal plugin (GitHub repository anthropics/claude-for-legal) states that it does not silently skip documents. Every document the user pointed at gets a row, and one that couldn't be read gets a row of `needs_review`, the state calling for a human, with a note. The skill sets two related limits. It does not replace reading the documents and only tells the reviewer where to look. It also does not pretend that a paraphrase is a quote, because, in its words, "The evidence trail is the whole point."